Priya runs a support queue for a logistics company and keeps a shared Slack thread with Claude open all day. Last week she suspected the answers had gotten shorter and wondered whether a different model had started replying, but she had no way to check.

With Claude Tag, a single Claude model writes each reply in Slack, and the footer under every reply names the model that produced it. Priya can read that footer to learn exactly which model is answering. If she wants another one, she asks for it in ordinary words, just as she would hand Claude any other task, and then checks the footers of later replies to confirm the change took hold. No command syntax is needed; a plain request in the thread does it.